**Q: In the Claude Cookbook's LlamaIndex RAG example, Claude produces the embeddings too, doesn't it? I assumed one model did both jobs.**

It doesn't. The Python notebook "RAG pipeline with LlamaIndex" (published March 1, 2024) uses two models. Claude Opus 5.5 (`claude-opus-5-5`) is the LLM, and a separate Hugging Face model, `BAAI/bge-base-en-v1.5`, is the embedding model, meaning the one that turns text into vectors for the index:

```python
from llama_index.embeddings.huggingface import HuggingFaceEmbedding
embed_model = HuggingFaceEmbedding(model_name="BAAI/bge-base-en-v1.5")
```

The notebook installs `llama-index-embeddings-huggingface` for this class, and afterwards registers the object:

```python
from llama_index.core import Settings
Settings.embed_model = embed_model
```